A holiday, seasonal, promotion, launch or announcement email can be built as a responsive template by one skill in Email Template Design – Automations.app, a plugin listed in the Claude marketplace. According to the listing, this skill does not fabricate offers, dates or urgency when it creates those templates. Its name is `campaign-html-template`.